**Q: I've been building frontends for years and I'm skeptical of "design" tooling. What exactly does Anthropic's Frontend Design plugin claim its output has?**

Its README claims production-ready code with four qualities:

- Bold aesthetic choices
- Distinctive typography and color palettes
- High-impact animations and visual details
- Context-aware implementation

Three of the four concern how the interface looks: the overall aesthetic, the type and color, and the motion and detail. The fourth concerns the implementation, which the README calls context-aware. These are the README's own descriptions of the `frontend-design` plugin, one of the plugins Anthropic develops and maintains in the `claude-plugins-official` GitHub repository, and they support its stated goal of interfaces that avoid generic AI aesthetics.